# How to Set Up and Run a Competitive Teardown in Claude Cowork

These steps lead from loose files to a scored comparison of competitor screens.

**1. Connect the tools Claude should use.** Add a connector, which is a link between Claude and an outside system, for each tool involved. Direct access to your systems makes Claude more powerful, and you decide what permissions and access it gets.

**2. Gather the material.** Drag your competitor flow screenshots, the competitors' help-center PDFs, your own current screens and your heuristic rubric into one folder on your machine. An example layout:

```
Competitive / Teardown-Q2
  competitor-a-onboarding.png
  competitor-b-checkout.png
  heuristic-rubric.pdf
```

**3. Make it the working folder.** Open the Claude desktop app and give Claude access to that folder. It serves as both input and output, since Claude reads the files there and writes the scored teardown back into it.

**4. Create a project if this work recurs.** For regular teardowns, create a project from the folder. Your rubric and memory then stay attached.

**5. Send the prompt.** With the folder showing in Cowork's chat bar, paste this:

```
Run a heuristic audit of these competitors. Score each screen against Nielsen's ten heuristics plus our three custom ones, note where each competitor is stronger or weaker than us, and end with the three patterns worth stealing and the three to avoid.
```

The phrase "stronger or weaker than us" asks for a comparison with your product, whose current screens went into the folder in step 2.